`listener_toggle` is the WebSocket message that a client sends to the server to enable or disable a listener in the email-agent demo (anthropics/claude-agent-sdk-demos). A listener is an event-driven TypeScript script that reacts to email events. In the Listeners specification, `listenerId` is a string that identifies the listener and `enabled` is a boolean that states whether it should be active.

```typescript
// Client → Server
{
  type: "listener_toggle",
  listenerId: string,
  enabled: boolean
}
```